Overnight, Claude updated the unit tests for a data analyst's reporting scripts. In the morning he wants to see the edits, ask for one more adjustment, and send the result to a colleague for review. He also wants to give the run a name he'll recognize next week.

With a Claude Code cloud scheduled task (research preview), each run can be opened as a full session. He opens the task's detail page at claude.ai/code/routines and clicks the run in the list of past runs. In the session he can see what Claude did, review the changes, continue the conversation to request his adjustment, and create a pull request.

To rename the session, he uses the **⋯** menu next to the session title. The same menu archives or deletes it. Archiving the session of a run that succeeded changes that run's status to **Cancelled**.